**Show me how to record a generated HTML file in a claude-api skill eval trace.**

Write the file under the variant directory (`baseline` here), then reference it on the assistant turn that produced it:

```json
{"role":"assistant","content":"...","attachments":[{"kind":"html","ref":"baseline/out/case_3.html"}]}
```

The `ref` is relative to the flow root, the `.claude/hillclimb/<flow>/` directory that the report builder reads, which is why the path begins with the variant name. That convention holds for every `ref` under both report builders. The full viewer renders the file for you, while the lite report only links the trace file and leaves you to open the path, so don't switch to another path style because you expect the lite report.